Amazon Bedrock supports Claude Managed Agents multiagent orchestration in beta, with a restriction on the agent's `multiagent` block: the only type it takes is `coordinator`, which lets an agent delegate to subagents that the developer lists. The `multiagent_20261001` type isn't available on that platform. Advisor models, which a session's primary thread would consult for guidance, aren't available there either.